On each new message, a gardening advice agent rewrites its `system` prompt to include the latest local forecast. The developer inherited this Claude API code and has a hunch that rewriting things mid-conversation causes trouble, though she hasn't looked at caching numbers yet.

The subcommand for this is `/claude-api preserved-thinking-migration`. It addresses applications that modify earlier turns between calls, whether the modification touches previous messages, `system` or `tools`. A developer can arrive there from two directions: caching isn't working, or the code is suspected of changing earlier turns. Her hunch is the second case.

If she raises it in `/claude-api latency-optimize`, the workflow reads her loop first, points to the line that rewrites `system`, and offers the migration one time. Saying yes continues the work in the same session. Had the loop changed nothing between calls, the workflow would have told her so.